A platform engineer setting up Claude Code for a colleague needs to know where the progress display's behavior is configured and what the defaults are. The Code Modernization plugin's live progress pane (early access) has six options: `system`, `track`, `panel`, `xray`, `commandPrefix` and `legacyDir`. They are set in `/config`, or under `pluginConfigs` in settings. Three of them cover context and naming. `xray`, on by default, attaches what the analysis already established about a legacy file as context when Claude reads that file. `commandPrefix`, which defaults to `/code-modernization:modernize-`, sets how the pane writes the plugin's commands. `legacyDir`, which defaults to `legacy`, names the read-only tree. The engineer can leave all three alone unless one of those defaults doesn't fit the workspace.